**Q: In my async app I await the raw-response request and then call `resp.parse()` plainly, as I always have. Is one `await` still enough in the 1.x Python SDK?**

No. With the async client of the `anthropic` Python SDK 1.x, the methods that read a `.with_raw_response` result need their own `await`. Four methods are affected: `parse()`, `json()`, `text()` and `read()`.

```python
# resp came from .with_raw_response on the async client
message = await resp.parse()
data = await resp.json()
body = await resp.text()
raw = await resp.read()
```

Note that `text()` and `read()` are also the 1.x replacements for the old `.text` and `.content` attributes, so a 0.x line like `resp.text` turns into `await resp.text()` in async code. This is a breaking change, so search for every async use of `.with_raw_response` when you upgrade.